**Q: I run faculty workshops at a small college, and I keep being asked how to bring AI skills into the classroom. Does Anthropic have training for the people who do the teaching, as opposed to the students?**

Yes. Teaching AI Fluency is a Claude Academy course built for that role. It equips academic faculty and instructional designers to teach AI fluency and to assess it in instructor-led settings. The course builds on the 4D AI Fluency Framework, whose four Ds are Delegation, Description, Discernment and Diligence. On top of that framework it adds strategies in three areas: assessment, assignment design, and applying the framework within a specific discipline.